**Q: What numbers can Claude pull out of Oneteam?**

For reports and analytics, Oneteam says its connector lets Claude query engagement metrics and user counts over time, per-community statistics, performance reviews and survey results. Communities are one of the units in a Oneteam organisation's structure, alongside teams and function groups, so per-community statistics show figures at that level. The tools in this area include `get_analytics`, `get_performance_report` and `get_survey_report`. You ask for the data in natural language, and each tool operates on one organisation that you belong to.